A list of 80 approved hosts is too long for one web tool in Claude Managed Agents, and a hostname containing non-ASCII characters does not qualify either. Managed Agents, whose support for this feature is in Beta, permits up to 64 domains per list and requires them to be written in ASCII, which differs from the Messages API. These limits cover both web domain restriction fields, `allowed_domains` and `blocked_domains`, whether they are set for `web_search` or for `web_fetch`.